**Q: I spend my day in Claude Code. Can I just ask it about my security findings without opening the Claude Security page?**

Yes, through the Claude Security connector (MCP). With the connector, both Claude and Claude Code can list and read your Claude Security projects and findings. They can also resolve or reopen a finding when you ask, so a request like "list the findings in my payments project" or "reopen this finding" fits what it does.

For creating and managing projects and their repositories, use the Claude Security API, which supports those operations with a personal access token. Claude Security is in beta for users on Enterprise plans.